The `400` status from Claude API organization webhooks (beta, `/v1/organizations/webhooks`) includes two cases that come from the state of the organization. In the first, the organization has no default workspace, which is the workspace where Anthropic stores its webhook endpoints. In the second, the request would leave the organization with more than 32 organization webhook endpoints. An organization already at 32 can remove one with `DELETE /v1/organizations/webhooks/{webhook_endpoint_id}` before it creates another.